**So the progress pane in the code-modernization plugin works out for itself whether a module is proven?**

No, the live progress pane of this Claude Code plugin only displays verification verdicts. A script computes them, and after `/code-modernization:modernize-verify` has run the pane shows what `analysis/<system>/VERIFICATION.json` says for each built module. The pane is also strict about what it accepts. A verdict has to be exactly `PROVEN`, `PARTLY PROVEN` or `NOT PROVEN`, and a verdict with any other wording is ignored.